Rehearsing for an interview, exploring a new topic during a commute or a workout, and talking through an idea the instant it arrives are all things you can do by speaking with Claude. So are hearing a rundown of the day ahead while you get ready and developing a thought aloud when a keyboard would slow you down. For each of these, the Claude apps offer voice mode, a complete spoken conversation in which you talk and Claude talks back.